**Browser booleans in the Compliance API's effective organization settings**

- `built_in_browser_enabled` ("Built-in browser"): Claude can open websites with the built-in browser of the Claude desktop app.
- `built_in_browser_data_import_enabled` ("Import cookies from other browsers"): members can import cookies and site data from other browsers into the built-in browser.
- `browser_captcha_attempts_enabled`: members can have Claude try to solve CAPTCHAs and other human verification challenges when it works in a browser.
- `browser_sign_in_code_lookup_enabled`: members can have Claude find and use one-time sign-in codes in a browser.
- `claude_in_chrome_enabled` ("Claude in Chrome"): members can use Claude in Chrome.

The quoted words are admin labels, which can change. All five come from GET `/v1/compliance/organizations/{organization_id}/settings`.